**Review comments on a draft explainer for an app built on the Anthropic API**

A developer whose company builds on the Anthropic API, one of Anthropic's commercial offerings, wrote three sentences about Anthropic's practices. A reviewer corrected each one.

> "Anthropic's Privacy Policy explains how the personal data you enter in our app is handled."

This points readers to the wrong document. Where Anthropic acts as a data processor, handling personal data on behalf of a commercial customer using its Commercial Services, Anthropic's Privacy Policy does not apply. The commercial customer is the controller in those cases, and people learn how their personal data is handled from that customer's policies. The sentence should refer to the company's own policy.

> "Anthropic trains Claude on any web page it can reach, including pages behind a login."

This is inaccurate. Under the policies and guidelines that govern its data collection, Anthropic stays out of password-protected pages and does not get around CAPTCHA controls. It also carries out due diligence on licensed data. The revised sentence can state these as steps Anthropic takes to minimize the privacy impact of training on individuals.

> "Anthropic recommends sending personal data to Claude for better answers."

The actual guidance points the other way. Anthropic encourages users not to use its products and services to process personal data, and it lists that encouragement among its privacy safeguards. The reviewer asked for the sentence to be removed.